**An address where a label belongs**

A parking-finder app connects Claude to a remote server that reports free spaces. Writing the tool settings, the developer needs to say which server they apply to and reaches for the server's web address.

In the MCP connector, the beta Messages API feature for remote Model Context Protocol (MCP) servers, the link is made by name. Tool settings live in an MCPToolset, an entry of type `mcp_toolset` in `tools`. Its `mcp_server_name` field holds the `name` given to an entry in `mcp_servers`:

```json
{
  "mcp_servers": [
    {
      "type": "url",
      "url": "https://mcp.example.com/sse",
      "name": "example-mcp",
      "authorization_token": "YOUR_TOKEN"
    }
  ],
  "tools": [
    {"type": "mcp_toolset", "mcp_server_name": "example-mcp"}
  ]
}
```

The address stays in `url`, and the string `"example-mcp"` appears in both places. If the developer renames the server to `"parking"`, `mcp_server_name` becomes `"parking"` too. The request needs a beta header such as `mcp-client-2025-11-20`.